**Dropping the wait tool doesn't clear the label by itself**

A developer takes the wait tool out of a Claude Messages API request but leaves one running result in `messages`. Another cleans up all running and late results but still lists the wait tool. A third has only a late result left in the history. All three requests are classed alike, because the wait tool, a running result and a late result each suffice alone. In every case the request counts as one that uses async tools.